Turning unstructured text into a knowledge graph involves extracting entities, mining the relations among them, and removing duplicates, after which the graph can be queried across multiple hops. Claude handles each of those steps in a recipe published at platform.claude.com/cookbook. The Claude Cookbook dates it March 2026 and titles it "Knowledge graph construction with Claude."